**How should a startup check confirm that my configured Claude model supports my thinking setting?**

Ask the Models API and look at `capabilities.thinking.types` for that model. Read the key for the type that you plan to send, and treat every key separately: support for one type tells you nothing about another. Claude Mythos Preview shows why, as it accepts `"enabled"` but returns a 400 error for `"disabled"`.

A passing check isn't a promise that each request succeeds, so keep your error handling. A supported value can still be rejected for a different reason, with the effort level being one example. Claude Opus 5 and Claude Haiku 5.5 accept `"disabled"` at `low`, `medium` and `high` effort, yet return a 400 error for it at `xhigh` or `max`.